`com.anthropic.client.okhttp.AnthropicOkHttpClient` is the class a Java program imports to obtain a Claude API client from the Anthropic Java SDK. Its `fromEnv()` method takes no arguments and returns the client. The types that describe a request and its response sit in another package, `com.anthropic.models.messages`, which holds `Message`, `MessageCreateParams` and `Model`. The Java quickstart needs JDK 25 or later.

```java
import com.anthropic.client.okhttp.AnthropicOkHttpClient;
import com.anthropic.models.messages.Message;
import com.anthropic.models.messages.MessageCreateParams;
import com.anthropic.models.messages.Model;

static void main() {
    var client = AnthropicOkHttpClient.fromEnv();
}
```